Her manager sees the upgrade of a grant-application drafting tool as pure overhead, so a developer needs one slide showing what the nonprofit gains by leaving Claude Opus 4.5. The recommended replacement for that deprecated model, which retires on January 22, 2027, is Claude Opus 5.6.

| | Claude Opus 4.5 | Claude Opus 5.6 |
| :-- | :-- | :-- |
| Base input price per million tokens | $5 | $4 |
| Base output price per million tokens | $25 | $20 |
| Context window | 200K tokens | 1M tokens |
| Max output (synchronous Messages API) | 64K tokens | 128K tokens |
| Reliable knowledge cutoff | May 2025 | October 2026 |

The window grows fivefold, the output ceiling doubles, and both per-token prices fall. One caution belongs on the slide: the current tokenizer, introduced with Claude Opus 4.7, fits about 555k words in 1M tokens, against about 750k on earlier models such as Claude Opus 4.5.